`outputSchema` describes what a Model Context Protocol (MCP) tool returns. SEP-2106, a Final proposal created on 2026-01-06, lets it be any valid JSON Schema 2020-12 object, including schemas that validate arrays, primitives or complex compositions. It differs from `inputSchema`, the schema for a tool's arguments, in having no `type: "object"` requirement, because tool outputs can be any valid JSON. The proposal is a historical record, and the current MCP specification and changelog carry the authoritative requirements.